**What does `office_agents` mean in `product_surface`?**

*Some Compliance API local sessions have a `product_surface` starting with `office_agents`. My notes mark those endpoints as beta. What are these sessions, and are the notes current?*

Values of `product_surface` that begin with `office_agents` identify Claude for Microsoft 365 sessions, which run in Excel, PowerPoint, Word, and Outlook.

Your notes are out of date for these sessions. On September 24, 2026, the Compliance API local session endpoints left beta for Claude for Microsoft 365 sessions in those four apps. The announcement was scoped to that set of sessions. When you pick them out in code, match on the `office_agents` prefix rather than on one exact string, because the sessions are identified by values beginning with it.